**What does `IP validation failed: <ip> is not a private address` mean in the proxy logs for a Claude Platform MCP tunnel?**

The hostname of your upstream MCP server, the one the proxy forwards to, resolved to an address outside the RFC1918 private ranges. Those ranges are `10.0.0.0/8`, `172.16.0.0/12` and `192.168.0.0/16`, and by default the proxy dials nothing else, as protection against SSRF (server-side request forgery).

When the address is legitimate, add the narrowest CIDR that covers it to `upstream.allowed_ips`. Setting that key replaces the RFC1918 default instead of extending it, so also list the private ranges that your other upstream servers use. Avoid `0.0.0.0/0` outside local testing, since it turns SSRF protection off entirely. MCP tunnels are in research preview on Claude Platform.